**Zoom Meeting SDK on Electron: what is my backend actually responsible for in auth?**

Three jobs, as laid out in the authentication pattern of the partner-built Zoom plugin in Anthropic's knowledge-work-plugins repository. First, the backend accepts meeting context inputs. Second, it generates a Meeting SDK JWT (JSON Web Token), and that token should be short-lived. Third, it returns the token to an authenticated Electron client session. The word "authenticated" is a condition of the pattern: the recipient is a client session that has been authenticated. Once the token is delivered, the Electron app takes over and passes it to the SDK's auth module.